The Linear OAuth app for the Linear × Claude Managed Agents bridge (a quickstart in `anthropics/claude-quickstarts`) is created in Linear under Administration → API → OAuth Applications → Create new. With `<url>` standing for the bridge's public URL, its settings are:

- Developer URL: any real `https://` URL, since the field is cosmetic.
- Callback: `<url>/oauth/callback`.
- Webhook: `<url>/linear-webhook`, with events set to Agent session events.

Once the app exists, its client ID, client secret and webhook secret are copied into `.env`.